**I'm putting together a budget. If we go annual on Claude Team with 10 regular seats, do we pay in monthly installments or all at once, and how much?**

In Anthropic's annual billing example for the Claude Team plan, the whole year is charged at the start. A subscription beginning on January 1 with 10 Standard seats is charged $2,400 on January 1, worked out as $20 × 10 seats × 12 months. That figure uses US prices and excludes taxes. Pricing, currency, and tax handling vary by region, and prices and plans are subject to change at Anthropic's discretion, so confirm the current rate for your location at claude.ai/upgrade before you finalize the budget.